Priya, a recent law graduate, has paid for a commercial bar course, while her roommate Tom is preparing entirely on his own. They wonder why the same planning tool asks her an extra question and skips it for him.

The difference comes from Step 2.5, "Supplement vs. replace," in the study-plan skill (`/law-student:study-plan`) of the Law Student plugin in Anthropic's claude-for-legal GitHub repository. The skill checks the `Prep course` field in the student's profile at `~/.claude/plugins/config/claude-for-legal/law-student/CLAUDE.md`. When that field names a structured commercial prep course, as Priya's does, the student already has a course calendar, so the step applies and the plan must take one of two roles. When the field says `self` or `N/A`, as Tom's does, the step is skipped because there is nothing to supplement.